**What workspace trust permits in Claude Code**

Workspace trust is the approval you give a folder in Claude Code, and it has real consequences: files in a trusted folder can run commands on your computer, for example through hooks and the `apiKeyHelper` setting. Before trusting a repository you didn't write, read every `.claude/` folder and every `.mcp.json` file it contains. Include the ones in subdirectories, not only those at the top level.